**Which documents a lexical search hands back**

For a query like "a INC-2023-Q4-011", the documents worth returning are the ones with more occurrences of the heavily weighted term, the rare incident ID, rather than the lightly weighted word "a". Selecting documents by how many instances of the higher-weighted query terms they hold is the closing step, "find best matches", of BM25 (Best Match 25). Claude Academy teaches this algorithm for RAG (retrieval-augmented generation) pipelines in "Building with the Claude API".